**MDM keys that restrict the deployment mode**

A key that restricts the deployment mode, when present in a device's MDM (mobile device management) profile, makes Claude Desktop on third-party (3P) ignore the Enterprise Admin Console, the browser-based configuration editor on claude.ai. The key also affects a device that already moved to the console's configuration: that device stops using the console's configuration at its next launch.